# A Conversation About Branch Protection and `ant apply`

Two engineers are setting up GitHub Actions to run `ant apply` (`ant` CLI 1.30.0 or later), which syncs Claude API resources with repository files and records their IDs in the lockfile `claude-lock.json`.

**Priya:** Our ruleset blocks direct pushes to `main`. Does that affect the workflow?

**Tomás:** It does. The job has to push the updated lockfile to the default branch, and the rule stops it.

**Priya:** What goes wrong if the push never lands?

**Tomás:** The following run creates the new resources all over again, scheduled deployments among them. If the earlier run updated something as well, the following run refuses to apply instead.

**Priya:** How do we let it through?

**Tomás:** Add a GitHub App to the ruleset's bypass list and set `token` in the `actions/checkout` step to the app's installation token. The workflow also has these settings:

```yaml
on:
  push:
    branches: [main]
    paths-ignore: [claude-lock.json]

jobs:
  apply:
    environment: agents-prod
    permissions:
      id-token: write
      contents: write
```

**Priya:** Why two permissions?

**Tomás:** `contents: write` covers pushing the lockfile commit. `id-token: write` is for requesting the identity token.

**Priya:** A job that pushes to `main` and triggers on `main` sounds like a loop.

**Tomás:** `paths-ignore` prevents that, because the lockfile commit doesn't start the workflow. The `agents-prod` environment is something we protect in GitHub, with required reviewers and `main` only.

**Priya:** I assume we skip the commit when the apply step fails.

**Tomás:** No, the commit step gets `if: always()`. A partial apply still records what it created, and that record has to reach the default branch at the end of the job.